**Q: Aren't plugin skills in Claude Cowork fixed? /vendor-review doesn't know what our Legal team accepts, so I figured we'd correct it by hand forever.**

They aren't fixed. A plugin skill such as `/vendor-review`, from the Operations plugin, is a starting point. You can customize it with your own practices, or save a task you've done as a skill of your own, in a few minutes of conversation:

```
Make what we've done in this task so far into a skill, or edit the /vendor-review skill with my feedback.
```

It runs with your standards from then on. A customized `/vendor-review` carries your standard fallback positions, your redline format, and what Legal will and won't accept. Share it with teammates so every category owner walks into renewals with the same prep.